While applying to Anthropic on behalf of a county permits office, a developer sees a prompt for a business check and is about to click through it. The office is a government agency that uses Claude inside a vendor's case-tracking product. It followed the vendor's link to apply for zero data retention or Enterprise Frontier Safeguards (in beta) in the Verification Portal, Anthropic's site for applying to programs. The right move is to pause before starting the check. When the portal asks a government agency for a business check, the agency should first ask its Anthropic account team or contact Anthropic support. The way to reach support is described at https://support.claude.com/en/articles/9015913-how-to-get-support. Either channel works, and the conversation comes before the check begins.